**Finding a subagent's isolated worktree after it finishes (Python Agent SDK)**

If a subagent worked in an isolated worktree and Claude Code kept it, the finished result of the `Agent` tool tells you where to find it. The branch is reported as well, but only for a worktree that Claude Code made with git. Neither value is guaranteed, so Python Agent SDK code should allow for both keys being absent from the `"completed"` output. The location is in `worktreePath`, and the branch is in `worktreeBranch`.